**A user's mod shows `loaded` although only organization mods are allowed**

Seeing `loaded` next to a user-installed mod's hooks module doesn't mean that a Claude Code "only your organization's mods" policy failed. That line comes first even when the mod, a plugin that runs code inside Claude Code, is then refused. The evidence appears later in the log:

```text
refused by cc-plugin-sec-default: mods are limited to your organization's by policy (allowManagedModsOnly)
```

For the organization's own mod, the sign of success is `tier prepend` on its `hooks module` line. Both lines are in the debug log of a session that an administrator starts on a test machine with `claude --debug`.